**Q: So if I'm reading the Zoom plugin's scope list correctly, a single write scope lets me create a Digital Signage playlist, change its items and rooms, and delete it later?**

That reading is correct. The Zoom plugin's granular OAuth scopes reference maps all five playlist-changing endpoints to `zoom_rooms:write:digital_signage_library_playlists:admin`, or `zoom_rooms:write:digital_signage_library_playlists:master`. Those endpoints are:

- Add a Digital Signage library playlist
- Update a Digital Signage library playlist
- Delete Digital Signage library playlist
- Update Digital Signage library playlist content items
- Update Digital Signage library playlist published rooms

Reading playlists is mapped to a different scope, `zoom_rooms:read:digital_signage_library_playlists:admin` (or `:master`), in the same Zoom Rooms Content table.